**Reviewing a PR that ports our Claude Enterprise report calls to `/analytics/usage`. It still has `bucket_width=1h` and `user_ids[]`. Approve?**

Request changes, because both parameters have new names in the beta Usage and Cost Analytics API. `bucket_width` is now `time_bucket_width` and takes the same values, and `user_ids[]` is now `actor_ids[]`, which takes the same tagged `user_...` IDs. Only the names need editing:

```
before: bucket_width=1h&user_ids[]=user_...
after:  time_bucket_width=1h&actor_ids[]=user_...
```

Check the calls that never set a width as well. The legacy `usage_report` and `cost_report` fall back to `1d`, whereas `time_bucket_width` is optional and has no default; omitting it returns totals for the whole range. Those calls need an explicit `time_bucket_width=1d`, plus `ending_at`, to keep daily rows.